**Q: I'm new to the Claude API and my conversations are getting long. Is there a way to ask for a summary when I decide it's time, instead of having it happen in the middle of someone's turn?**

Yes, that is compaction on demand, available in beta. You send a separate request that contains the conversation's messages, and it returns a summary that can take the place of those turns. With the Python SDK, call `client.beta.messages.create` with the `compact-2026-09-04` beta and `compaction={"type": "summarize"}`:

```python
summary = client.beta.messages.create(
    **request,
    betas=["compact-2026-09-04"],
    compaction={"type": "summarize"},
)
```

Here `request` holds the conversation's model, `max_tokens`, system prompt, messages and other settings. Because the summary comes from its own request, you can send it in the background so that no turn waits for it.